Claude Opus 3, Claude Opus 4 and Claude Opus 4.1 are the retired members of the Opus line. Their full IDs and retirement dates are `claude-3-opus-20240229` (Jan 5, 2026), `claude-opus-4-20250514` (Jun 15, 2026) and `claude-opus-4-1-20250805` (Aug 5, 2026). None of them is available on the Claude API, Claude Platform on AWS, Microsoft Foundry or Claude Models on Google Cloud (Anthropic managed). Amazon Bedrock and the Google-managed offering on Google Cloud determine their own schedules.